**Claude said it would fix my file with the text editor tool, but the file on disk is unchanged. Isn't the API supposed to apply the edit?**

No. The text editor tool (`str_replace_based_edit_tool`) in the Claude API is a client-side tool that runs in your environment. When Claude sends a `str_replace` call in a `tool_use` block, it is asking for a replacement, and your application has to perform it. Once the file is changed, report the outcome in a `user` message holding a `tool_result` block:

```json
{
  "role": "user",
  "content": [
    {
      "type": "tool_result",
      "tool_use_id": "toolu_01PqRsTuVwXyZAbCdEfGh",
      "content": "Successfully replaced text at exactly one location."
    }
  ]
}
```

Set `tool_use_id` to the `id` of the `tool_use` block you are answering; in this example Claude's call had the `id` `toolu_01PqRsTuVwXyZAbCdEfGh`. The `content` field describes what happened.